A tester of a bird sighting log starts adding its Claude connector, gets distracted, and starts again in a second tab. Finishing in the first tab then answers the second tab's connection attempt.

In the beta flow for signing up with Claude, each attempt is kept apart by a random value. When Claude's request, the one asking for access to the person's account, arrives at the authorization server, the server first validates it like any other authorization request. It then generates a new random value and saves the request, along with the current time, in the browser session under that value. The pages that follow carry the value, so two open tabs don't mix. The saved time is needed later, because the request can only be completed within 30 minutes. Signing in with Claude is a Beta Service whose behavior can change.